**Required approvals alongside the Claude Approvals check**

Where the **Claude Approvals** check is a required check, GitHub's own required approvals setting should be no more than one. Any further reviewers belong in `seats` in the Approvals policy file, which is where the policy states how many people it asks for. With a higher number set in GitHub, a pull request can stay blocked even after the **Claude Approvals** check passes.